# Architecture decision record: where we obtain refresh tokens

**Status:** accepted

**Context.** Our product supports signing in with Claude, a Beta Service whose behavior can change, and it holds a refresh token for each person who uses it. We are adding sign-up from our Claude connector. In that flow Claude sends a request to our authorization server, we save it in the browser session under a random value, and we send our own sign-in request to `auth.claude.com`. One proposal was to reuse the product's request builder unchanged, including `offline_access` in `scope`.

**Problem.** A new sign-in from the connector that includes `offline_access` can end our product's refresh token for that person.

**Decision.** The connector's sign-in request omits `offline_access`. We request a refresh token only when the person signs in from the product.

**Other differences in the connector request.** The builder needs four further changes:

* It sends the redirect URI that points to our authorization server.
* It sends the saved request's random value as `state`, not the one that Anthropic's sign-in sample creates.
* It stores the `nonce` and code verifier under the same random value.
* It copies no value from Claude's request.

**Consequences for the callback.** Because `state` is the random value, it is also the key for finding Claude's saved request when the person returns from Claude's approval page. The handler finds that request, checks the callback's `iss`, exchanges the code, and validates the ID token. Account lookup starts only after those steps.